**Questions about when Claude answers in Slack under Claude Tag**

These answers cover `guest_policy` and `reply_mode` in the Claude Tag API, a beta limited to Claude Enterprise organizations.

*How do the claude.ai guest labels map to API values?*
**Full access** is `{"type": "allow"}`, and Claude answers. **Restrict** is `{"type": "restrict"}`, and Claude doesn't. **Channel only** is `{"type": "channel_only"}`, and Claude answers with just the channel's own attached Bundles. Setting that last value gives `400` where the organization lacks it. Members and guests alike are subject to the policy as long as a Slack guest is present.

*A session ended after the workspace's guest policy changed. Is that expected?*
It can be. The workspace change itself ends no session at once, but in a channel inheriting the policy, the next message to a session can end it. Changing the policy on a channel, including during Set Up Slack Channel, can end running sessions in the background without the response waiting.

*Why did Claude reply in a `mention_only` channel when nobody mentioned it?*
Either Claude was already part of that thread, or the channel is a code channel, one started from another channel. There a person's messages get replies without an @-mention.

*Does `thread` mode give every message a session?*
No. It opens a session in a thread under new top-level messages from workspace members, and some of those messages don't start one.